**`hostContext.toolInfo.id` as a cache key on claude.ai**

`hostContext.toolInfo.id` identifies an MCP App widget instance, and on claude.ai on the web it can stay the same when the widget loads again. A widget can therefore save its resolved server election key, the value that decides which copy stays live, in `localStorage` under that ID. On the next mount it reuses the saved key until the `toolresult` event arrives, and it switches to the event's key if there is one. The cache is an optimization, not a correctness guarantee, and on Claude iOS the ID is `undefined` for rehydrated conversations.